A crossword publisher's runbook labels all three running services "the Anthropic part", and the developer editing it suspects one of them is really a placeholder for her own clue-database tools. She is right.

With MCP tunnels on Claude Platform, a research preview feature that connects Claude to a private MCP server, the quickstart's tunnel stack has exactly two containers: the proxy and cloudflared. The third service is the MCP server, which runs alongside the stack as its own container and is not counted as part of it.

In the quickstart's Docker Compose file the service names are:

- `mcp-proxy`: the proxy, in the tunnel stack
- `cloudflared`: in the tunnel stack
- `hello-mcp`: the sample MCP server, next to the stack

Her runbook should therefore describe two tunnel containers plus one server container.